**Q: I want to display the tools and skills that my Managed Agents session has. What do those entries look like in the create response?**

Both lists live under `agent` in the session object that `POST /v1/sessions` (Claude Managed Agents, beta) returns. In this sample response, the toolset appears in `agent.tools` with type `agent_toolset_20260401`, enabled by default and with an `always_ask` permission policy:

```json
"tools": [
  {
    "configs": [],
    "default_config": {
      "enabled": true,
      "permission_policy": {"type": "always_ask"}
    },
    "type": "agent_toolset_20260401"
  }
],
"skills": [
  {"skill_id": "xlsx", "type": "anthropic", "version": "1"},
  {"skill_id": "skill_011CZkZFNu9hAbo3jZPRgTmx", "type": "custom", "version": "2"}
]
```

Every skill entry has `skill_id`, `version` and `type`. The type `"anthropic"` marks an Anthropic-managed skill such as `xlsx`, while `"custom"` marks a user-created skill with a `skill_` ID.